An app that lets users choose a Claude model by family alone, with no version field, needs one fixed Claude API model ID behind each menu item. The Opus and Sonnet entries both point to 5.6 releases, `claude-opus-5-6` and `claude-sonnet-5-6`. Haiku's entry is a 5.5 release, `claude-haiku-5-5`, and Fable's is a 5.2 release, `claude-fable-5-2`. Mythos is the only entry with a condition: a verified organization gets `claude-mythos-5-2`, and an organization without verification falls back to the Fable ID, `claude-fable-5-2`.